**Q: I thought the build-mcp-server skill had nothing on authentication and I'd have to work out OAuth by myself. Is that so?**

No, the skill in Anthropic's mcp-server-dev plugin has a reference file for it. `references/auth.md` covers OAuth, CIMD, DCR and token storage patterns. Two neighboring files are also useful while building. `references/tool-design.md` explains how to write tool descriptions and schemas that Claude understands well. `references/versions.md` is a ledger of version-sensitive claims, which the build-mcp-server skill says to check when updating.